A developer who wants to project a Zoom SDK bill, manage spending or reduce it needs a count of the minutes used. That count covers two kinds of activity: Video SDK sessions and Meeting SDK meetings. Tracking and calculating those minutes is the subject of `minutes-calculation.md`, one of the use cases under the general skill of the Zoom plugin for Claude, found in the anthropics/knowledge-work-plugins repository on GitHub under `partner-built/zoom-plugin`.